A job that took 102 tool calls was handled by 3 scripts once an inventory agent had been decomposed, and its running time fell from 488 seconds to roughly 100 seconds. Those before-and-after numbers are the ones that Anthropic's StockPilot workshop measured. They describe the daily low-stock sweep, which the workshop's 12-task eval suite identifies as task F1.